**How do I archive a `vlt_` object from Ruby? (Claude Managed Agents)**

One line does it. An ID with the `vlt_` prefix belongs to a vault, the container where Claude Managed Agents (beta) keeps credentials for MCP servers such as Slack or GitHub. Pass the ID of the vault itself, not the ID of a credential inside it, and pass it positionally with no keyword. The Ruby SDK method that receives it is `client.beta.vaults.archive`.

```ruby
client.beta.vaults.archive(vault.id) # vault.id looks like "vlt_01ABC..."
```